**Q: My Claude Managed Agents session called one of my custom tools and then just stopped. Did it crash?**

No, it is waiting for you. In Claude Managed Agents, your application runs custom tools. Each call arrives on the session's event stream as an `agent.custom_tool_use` event with the tool's `name`, its `input` and an `id`. The session then emits `session.status_idle` with `stop_reason.type` set to `"requires_action"`, and it stays paused until your code posts a result. With the Python SDK, you can watch for both events:

```python
for ev in stream:
    if ev.type == "agent.custom_tool_use":
        print(ev.id, ev.name, ev.input)
    elif ev.type == "session.status_idle":
        stop = getattr(ev, "stop_reason", None)
        if stop is not None and stop.type == "requires_action":
            print("waiting for a tool result")
```

Here `stream` comes from `client.beta.sessions.events.stream(session_id=session.id)`. Answer with a `user.custom_tool_result` event to continue.